Work on an MCP (Model Context Protocol) SDK in a language such as TypeScript or Python counts toward advancing in the project, and so does building testing infrastructure or improving tooling and the developer experience. A contributor who does this kind of work is following what SEP-2148, the Specification Enhancement Proposal titled MCP Contributor Ladder and created 2026-01-15, lists as the code contributions pathway.